Organization-level account deletion, which means deleting an organization's whole Claude Team or Enterprise plan, is handled by contacting Anthropic Support. The request must be made by the account's Primary Owner. This is stricter than the rule for deleting a single removed user's account and data, which either an Owner or the Primary Owner can ask Support to do.